**Q: We've iterated on a transport solution with the MCP Transports WG for a while. When does it go to the Core Maintainers, and in what form?**

It goes once the group has reached consensus under its decision-making process, and it goes as an SEP, the proposal format handled by the Model Context Protocol's SEP process. This presentation is the last of the four steps in the Transports Working Group's problem-first workflow, following the problem statement, the definition of a solution, and review and iteration. Group consensus alone does not change the specification. An additive spec change needs working group consensus followed by Core Maintainer approval, and a breaking or fundamental change needs wider review on top of both.